**I'm new to the Agent SDK. I sent an image with my message, got no error at all, but Claude replied as if the picture wasn't there. What went wrong?**

Check whether the image block in your message has a `source` object. When it's missing, the Agent SDK doesn't raise anything in your code, which is why the run looked clean. In place of the image, Claude is handed this text note:

```text
[Image could not be processed: image block has no source object]
```

Claude then answers without the image. Since there is no exception to catch, the fix sits on the sending side: go through each image block you build and confirm that it includes `source`.